Fast mode, which gives supported Claude models up to 2.5x higher output tokens per second, is eligible for HIPAA readiness. It is also eligible for zero data retention, with restrictions for Covered Models. The applicable endpoint for both kinds of eligibility is `/v1/messages` with `speed: "fast"`, which is the Messages API request form of fast mode.